`slack_parent_channel` is a settings level reported by the `anthropic_beta_claude_tag_slack_workspaces` data source of the Anthropic Terraform provider, where `items.sources` says which level each setting's value comes from. Under `environment_id`, `guest_policy` and `instructions` alike, it holds one read-only string, `slack_channel_id`. This is the parent channel's identifier, starting with `slch_`.

```
items.sources.environment_id.slack_parent_channel.slack_channel_id
items.sources.guest_policy.slack_parent_channel.slack_channel_id
items.sources.instructions.slack_parent_channel.slack_channel_id
```